An HR platform that screens with AI, a document system that classifies with it, or a CRM with AI scoring may be running without the company knowing. Employees may also be using Perplexity, Claude, Gemini or ChatGPT without central approval. And approved products can carry AI that many organizations never triaged as such, including Zoom AI Companion, Gmail smart compose, Salesforce Einstein, Microsoft Copilot and Slack AI summaries. Anthropic's ai-governance-legal plugin asks about all three groups in the shadow AI discovery step of its cold-start interview.